**Questions and answers: Claude Code commands in version 2.1.345**

The answers below describe the release of December 10, 2026.

**What happened to `/release-notes`?**
It was renamed `/changelog`. The command showed what was new since your last update and could be searched. The old name kept working, so typing `/release-notes` was still valid.

**Why doesn't `claude login` open a session?**
Before this release, `claude login` and `claude logout` started a session. In 2.1.345 they were changed to point you to the right commands:

```
claude auth login
claude auth logout
```

**Why did `claude purge` exit with status 1 on my Windows machine?**
In a few Windows setups, the command was changed to leave data where it was and exit with status 1. One such setup is a `~/.claude` folder linked to a network share. The command's output lists what to delete by hand.

**How do slash commands behave in screen reader mode?**
Up and Down were made to move through the `/` and `@` suggestions. Enter ran a command only in two cases: you had arrowed to it, or you had typed its full name. Typing `/chan` and pressing Enter would therefore not run `/changelog`.

**What else improved for screen reader users?**
Questions and forms from MCP servers, tabs and `/diff` began to say what was selected, and Ctrl+C cleared the text field in prompts.